Value, state, verbatim quote and location are the four parts of each cell in a corporate-legal tabular review. They are filled in by sub-agents working in parallel, one per document, a stage that begins only after the schema has been tested on a small sample. Outliers and inconsistencies in the results are then flagged during a normalization pass. Both stages are steps of the `tabular-review` skill, found in the `corporate-legal` plugin of Anthropic's `anthropics/claude-for-legal` repository.